**What should QA test that error monitoring won't catch?**

*Our PHP app had thinking off on Claude Sonnet 5.5. It now uses adaptive thinking on Claude Sonnet 5.6, and our alerts fire only on API errors.*

Write tests for three response changes, none of which raises an API error:

- **Block order.** A Claude Sonnet 5.6 response can open with `thinking` blocks, so code that treats the first block as the answer can break.
- **Token limit.** Thinking counts toward `max_tokens`. In PHP and Java the name is `maxTokens`, and in C# and Go it is `MaxTokens`. A limit chosen for the answer alone now has to cover thinking as well.
- **Progress updates.** The updates that the model gives between tool calls arrive empty by default.

The fix is to update how the app reads responses.